`--transform` is a global flag of the Anthropic CLI (`ant`) that applies a GJSON path, an expression for picking fields out of JSON, to the Claude API response. On list endpoints the path runs against each item. Combined with `--format raw`, it runs against the whole page instead.

```sh
ant beta:agents list --transform '{id,name,model}' --format jsonl
```

Here every agent in the list is reduced to its `id`, `name` and `model`.